A quality engineer reviewing a draft quote sees a bore listed for a customer's 3D file and asks where its size and its tolerance came from.

On path C1 of the `rfq-to-quote` skill in the Claude for Manufacturing plugin, which imports a customer's STEP file and is unverified, the two have different origins. A STEP file carries bodies, not a feature history, so holes and pockets are recognised from faces, such as the cylindrical and planar faces read with their sizes. Each recognised feature is a reading to confirm at the skill's Gate 3. Tolerances are another matter, since the path reads none from the STEP file. Every tolerance comes from a drawing or from the customer's text, and one found in neither place goes on the `unreadables` list.